**My understanding is that Claude only gets results for the merchant account I log in with when I use Pine Labs One. Is that correct?**

Yes. According to its Claude marketplace listing, the Pine Labs One connector scopes its results to the signed-in merchant account, and access is secured through OAuth, a standard protocol for authorizing one application to reach an account held in another. In practice, the stores, terminals, transactions, settlements and payouts that come back through the connector are those of the Pine Labs merchant account that signed in.